The ICD-10 connector for Claude accesses, on the provider side, a locally stored database of the 2026 ICD-10-CM and ICD-10-PCS code sets published by CMS and CDC/NCHS (the CDC's National Center for Health Statistics). The database includes the code structure (chapter, category, subcategory), short and long descriptions, and HIPAA transaction validity flags.